`/btw` and `/plugin`, two Claude Code slash commands, were both improved in version 2.1.187 (June 23, 2026). `/btw` received ←/→ arrow navigation, which steps through earlier answers. `/plugin` began surfacing the plugins that a user had not used recently, so that they could be cleaned up.